# Decision guide: which stored-auth flag to give the MCP Inspector CLI

The MCP Inspector shares OAuth results among its web, CLI and TUI clients. Several CLI flags work with that stored state, and the right one depends on where the login stands.

**Someone has already logged in through the web Inspector on this machine.** Choose `--use-stored-auth`. It reads the stored auth for `--server-url` and injects an `Authorization: Bearer` header. If a refresh token is stored, the refresh grant runs first, the fresh token is the one injected, and the rotation is saved. With no matching entry, the CLI exits `3` (`no_stored_token`) and lists the server URLs that it does have.

**A person is logging in now, or is about to.** Choose `--wait-for-auth <sec>`. The CLI polls the state file until a token for `--server-url` shows up, then injects it. When `<sec>` seconds pass without one, the exit code is `3` and the reason is `auth_wait_timeout`.

**The run is a CI job and must never turn interactive.** Choose `--stored-auth-only`. No browser opens, and neither interactive OAuth nor step-up (re-authorizing for additional scopes) is started. A token in the shared store is used, and its absence is an immediate failure.

```bash
mcp-inspector --cli "$URL" --transport http --stored-auth-only --method tools/list
```

**You only want to see what is stored.** Choose `--list-stored-auth`, which outputs `{ oauthStatePath, storedServerUrls }` and quits without connecting to anything.

**You want to discard the login and start over.** Choose `--relogin`. Before connecting, it deletes the stored OAuth for that server URL and revokes the grant at the authorization server. Adding `--no-revoke` skips the revocation. This flag applies to HTTP/SSE servers only.